**Q: I'm connecting to Zoom RTMS without the SDK. How is the handshake signature computed?**

It is a hex-encoded HMAC-SHA256 keyed with your client secret. The `zoom-rtms` skill, part of the partner-built Zoom plugin in the GitHub repository anthropics/knowledge-work-plugins, builds the message for a manual Zoom Realtime Media Streams (RTMS) connection from three comma-separated values: the client ID, an ID value and the stream ID. The ID value is `meeting_uuid` for meetings and webinars, and `session_id` for Video SDK sessions. The stream ID is the `rtms_stream_id` from the webhook payload.

```javascript
const crypto = require('crypto');

function generateSignature(clientId, idValue, streamId, clientSecret) {
  const message = `${clientId},${idValue},${streamId}`;
  return crypto.createHmac('sha256', clientSecret).update(message).digest('hex');
}
```